**Q: In Anthropic's morning-note skill, how do the overnight section and the calendar section differ?**

Overnight/Pre-Market Developments covers what has already happened, and Key Events Today covers the day's schedule. In the anthropics/financial-services template, the overnight section gives each company a one-line summary of its earnings or news plus "our take", along with any relevant sector or macro development. Key Events Today lists items by time: earnings calls, economic data releases with expectations set against the analyst's view, and conferences or investor days.

```
**Key Events Today**
- [Time]: [Company] earnings call
- [Time]: Economic data release (expectations vs. our view)
- [Time]: Conference or investor day
```